**Q: A colleague mentioned that Anthropic is giving Claude seats to research labs. What was actually announced, and when?**

On Aug 27, 2026, Anthropic announced the Claude Team plan for scientists, a new plan aimed at people who run labs. Anthropic said it was opening 10,000 seats for one year, each of them either free or discounted. The stated purpose is that someone who heads a lab can put Claude in front of the whole team. The plan falls under the Team account type, and the free or reduced pricing applies to labs that have been verified.